Under `$client->beta->messages->batches`, the Claude PHP SDK exposes message batches in its beta namespace. The names match those of `$client->messages->batches`, so results are still read with `resultsStream()`. What the beta namespace adds is the named argument `betas:`, accepted by `create()` when a batch is submitted and by `resultsStream()` when its results are read.

```php
$batch = $client->beta->messages->batches->create(requests: $requests, betas: $betas);

// After the batch has ended:
foreach ($client->beta->messages->batches->resultsStream($batch->id, betas: $betas) as $entry) {
    echo $entry->customID, "\n";
}
```